The one engineer who understands a pharmacy supplier's inventory bot is away until Monday. Meanwhile the bot, now on Claude Fable 5.2, returns 400 errors because its code shortens old messages before each request. A colleague needs chats running today.

The errors come from the prefix check, which rejects a request when something before a thinking block has changed. A beta option lets Claude Fable 5.2 or Claude Mythos 5.2 continue without the affected blocks. Send the `thinking-binding-controls-2026-08-01` beta header and set this field in the request:

```json
{
  "thinking": {
    "block_binding": {
      "prefix_mismatch_behavior": "drop_block"
    }
  }
}
```

The response then lists each dropped block in a top-level `input_transformations` array. Treat `"drop_block"` as a stopgap while the edit gets fixed, because dropping blocks can raise output tokens. The lasting fix is for the code to stop changing earlier messages.